A member who submits a Claude plugin to the organization's library and selects Required may find it published as Available to install, or offered to specific groups instead of everyone. That is expected in a Team or Enterprise organization that requires review. The submitter's selection only arrives preselected as a suggestion, and the final say on how the plugin is offered and who receives it belongs to the reviewer. That reviewer is an owner or someone with permission to review requests, who checks the plugin before publication.